**Briefing: scope, portability and security in Anthropic's create-cowork-plugin skill**

*Subject.* Anthropic's knowledge-work-plugins repository on GitHub contains a plugin named cowork-plugin-management. One of its skills, create-cowork-plugin, takes a user from an idea to a ready-to-install `.plugin` file for Claude Cowork. The components a plugin can hold are skills (knowledge or actions for Claude), agents (autonomous multi-step tasks), hooks (automatic behavior on certain events) and MCP servers (connections to external services). Several of the skill's best practices apply to the plugin as a whole.

*Scope.* The advice is to start small, with the minimum viable set of components. The skill states its reasoning directly: "A plugin with one well-crafted skill is more useful than one with five half-baked components."

*Portability.* Any path that points to something inside the plugin should be written with the variable `${CLAUDE_PLUGIN_ROOT}`. Hardcoded paths are never to be used. The variable appears in hook script paths and in the paths of local servers in MCP configs.

*Security.* Three practices are listed. Credentials are supplied through environment variables, remote servers are reached over HTTPS, and tool access follows least privilege.

*Supporting files.* Two reference files ship with the skill. The first, `references/component-schemas.md`, gives detailed format specifications for every component type: skills, agents, hooks, MCP, legacy commands and CONNECTORS.md. The second, `references/example-plugins.md`, shows three complete example plugin structures at different complexity levels. The skill's implementation phase points to the first file for the exact format of each component being created.